To reproduce the design explorations from Anthropic's "How We Claude Code" workshop sample, a user has to run a prompt personally, because that stage of the walkthrough is distributed as a prompt and nothing more. The stage is phase 2 of a three-phase, AI-assisted product development workflow, and its folder is named `phase-2-planning`. Within the cwc-workshops repository on GitHub, the prompt to run is found at `how-we-claude-code/phase-2-planning/PROMPT.MD`.